**Three monitor-watch patterns in Claude Tag**

Claude Tag supports three patterns for watching monitors and alerts in Slack, and the wording of the `@Claude` prompt decides which result comes back:

- A scheduled check that posts one line per service.
- A diagnosis of a single alert.
- A standing watch that posts only changes.

All three are set up with a Slack message in the channel that receives the alerts, and all depend on that channel having a Monitoring connection such as Datadog, Sentry or PagerDuty.